The release script at a bicycle rental company posts "tunnel live" to team chat as soon as the gateway pods are Ready and the `tunnel-client` log prints `relay authenticated`. For a Claude Enterprise MCP tunnel, that announcement comes too early. The log line shows that Anthropic accepted the connect token. It does not show that the tunnel domain is right or that the certificate is right, and Ready pods don't show that either.

A real tool call is the only proof of those two things. A member of the organization connects the fleet-status connector in claude.ai, signs in, and asks Claude to use one of its tools. Within 2 minutes, the engineer checks the `mcp-proxy` log for a `request completed` line with the connector's hostname and status `200` or `202`. The chat message belongs after that line appears.